**Response shape of List Federation Rules**

List Federation Rules (`GET /v1/organizations/federation_rules`), a beta endpoint of the Claude API, returns an object with two top-level fields:

- `data`: an array of `BetaFederationRule` objects, which are the federation rules on the current page.
- `next_page`: a string or null. The string is an opaque cursor for the next page, and null means there are no more results.

The number of results per page follows the `limit` query parameter, which defaults to 20.